**`Dreams.Cancel` and `Dreams.Archive` (Anthropic Go SDK, beta)**

`client.Beta.Dreams.Cancel` sends POST /v1/dreams/{dream_id}/cancel, and `client.Beta.Dreams.Archive` sends POST /v1/dreams/{dream_id}/archive. Each takes a context, the dream ID and its own params type, and each returns `*anthropic.BetaDream` plus an error. Together with `New`, `Get` and `List`, these make up all five methods on the Dreams service. There is no `Delete` method and no `Update` method.

```go
var cancelBody anthropic.BetaDreamCancelParams
dream, err := client.Beta.Dreams.Cancel(ctx, dreamID, cancelBody)

var archiveBody anthropic.BetaDreamArchiveParams
dream, err = client.Beta.Dreams.Archive(ctx, dreamID, archiveBody)
```